**Q: Does letter case matter for the label on a Google Cloud KMS key used with Claude? The permissions look fine, yet verification fails.**

Case matters. To pass verification as a customer-managed encryption key (CMEK), a Google Cloud KMS key must carry the organization label, and the label must hold your Anthropic organization ID in lowercase. A wrong label fails the check.

While you're looking at the key, check its version state too. The primary version has to be enabled, and a disabled or destroyed primary version makes verification fail. In the Claude Console, either problem appears as **Connection failed** when you click **Verify**.